**A checklist for the tool `description` field**

The `description` in a Claude API tool definition is plain text, and making it extremely detailed is the most important factor in tool performance. It should explain every detail about the tool. Review a draft against these four questions:

1. Does it say what the tool does?
2. Does it say when the tool should be used, and when it shouldn't?
3. Does it explain what each parameter means and how it affects the tool's behavior?
4. Does it list the important caveats or limitations?